**Every count limit for Claude Enterprise MCP tunnels in one place**

*Capacity planning. Give me the hard numbers for MCP tunnels.*

Five maximums apply to each MCP tunnel in Claude Enterprise:

- **Routes:** 100, including any for an OAuth authorization server.
- **Tunnel clients:** 4 at a time, where each pod or host that runs the tunnel stack is one client. Run 3 at most, since a change can add one.
- **Certificate authority (CA) certificates:** 2 that aren't revoked.
- **Connect tokens:** 20 that aren't revoked.
- **Setup tokens:** 20 that aren't revoked.

Expired CAs and expired tokens keep counting until they're revoked. One further maximum covers the whole organization: 10 tunnels that aren't archived, with each research preview tunnel in claude.ai included in that total.